The MCP connector on Claude Opus 5.6 doesn't accept every server name. A short name built from ASCII letters, digits, hyphens and underscores, like `example-mcp`, works unchanged. `localhost:8080`, which has a colon in it, is rejected. For a name that falls outside the short ASCII pattern, send a test request: if Claude Opus 5.6 refuses the name, the 400 error spells out the naming rules.